`platforms::google_cloud` is one of two cloud platform clients in the Rust `anthropic` crate that carry the Claude Managed Agents (beta) methods, and `platforms::aws` is the other. These methods are the ones found under `client.beta()`, such as those for creating agents and environments. The crate's remaining cloud platform clients do not have them, so an application built on one of those clients cannot call Managed Agents through it.